Some MCP (Model Context Protocol) servers cannot be hosted remotely, because they read files on the user's computer, control a desktop app, call services on localhost or require OS-level access. For a server that must run locally, Anthropic's `build-mcp-server` skill points Claude to a format that bundles the runtime together with the server, which spares users from installing Node or Python. The skill regards this as the sanctioned route for shipping local servers. The format is MCPB, and the `build-mcpb` skill in the same mcp-server-dev plugin takes over the work.